A microphone that quits sending audio, or a panel that remains hidden, now ends dictation with a stated reason for Claude Code users in VS Code. The automatic cutoffs grew as well: 15 seconds without recognized speech became 60 seconds, and the 2-minute cap became 10 minutes. Version 2.1.332 made these changes to VS Code voice dictation.